A prospect emails Helen, a paraplanner, an export that lists fund names and values but shows no purchase costs, no fees and no date. Helen wonders what the analysts should see in those cells when the details are passed along.

The analyst handoff template in the prospect-intake skill of Claude for Financial Advisors, Anthropic's plugin for Claude Cowork, supplies a fixed phrase: "— not shown on file provided". It fills in for a missing custodian/provider, statement/export date, share quantity, value, cost basis or fee. The template's holdings row shows the pattern:

```markdown
| [ticker/fund name] | [qty, or "— not shown on file provided"] | [$, or "— not shown on file provided"] | [$, or "— not shown on file provided"] | [$, or "— not shown on file provided"] |
```

The phrase tells the analyst team building the full proposal that the prospect's file lacked that item. In Helen's case it goes in the date, Cost Basis and Fees fields.